To identify the channel named as the origin of a guest policy or of instruction text, a Terraform configuration reads an identifier that begins with `slch_`. The Anthropic Terraform provider exposes it as the read-only string `slack_channel_id`, the only field of the `slack_channel` level. That level appears under both `sources.guest_policy` and `sources.instructions` in the `anthropic_beta_claude_tag_slack_workspace` data source, which describes a Slack workspace the organization has connected.

```
sources.guest_policy.slack_channel
  slack_channel_id   (String, read-only, starts with slch_)
```